**Q: I'm writing an enum for token categories in our reporting code. What token types does Claude's organization Analytics API define?**

The `BetaAnalyticsTokenType` type in the Claude platform's beta organization Analytics API has five values:

```
"cache_creation.ephemeral_1h_input_tokens"
"cache_creation.ephemeral_5m_input_tokens"
"cache_read_input_tokens"
"output_tokens"
"uncached_input_tokens"
```

Two of them share the `cache_creation.` prefix and differ only in the `1h` or `5m` part of the name, so keep the dot when you copy those strings into your enum. The other three, `"cache_read_input_tokens"`, `"output_tokens"` and `"uncached_input_tokens"`, contain no dot. Four of the five names end in `input_tokens`, and `"output_tokens"` is the one exception.